**A 404 when setting up a Slack channel for Claude Tag**

An archived Slack channel, a channel outside the stated workspace, and a channel that Claude's Slack app cannot see all produce a 404 when someone tries to set them up for Claude Tag through the Claude API. The status comes from a confirmation that Claude's Slack app makes with Slack ahead of the setup. That confirmation is part of the beta Set Up Slack Channel request, `POST /v1/organizations/claude_tag/slack_channels`.